**Origins of the SEP-1302 group design**

SEP-1302, the Final Model Context Protocol (MCP) proposal created on 2025-08-05 and kept as a historical record, based its Working Group and Interest Group design on experience with the informal Community Working Groups in the CWG Discord and with the Steering Committee Working Groups. It cites W3C's Working Groups and Interest Groups as precedent. For existing CWG and Steering groups, migration was a matter of sorting out which were "working" and which were "interest", without changing anything that already worked within each group's structure.